If launching `claude` inside a VS Code, Cursor, or Devin Desktop terminal once installed or refreshed the Claude Code IDE extension and no longer does, the Claude Code version explains it. That startup install and update happened on releases before v2.1.318. From v2.1.318 on, Claude Code leaves the extension alone at launch. On the older releases, the way to prevent the startup install was to set `autoInstallIdeExtension` to `false` in the global config file, `~/.claude.json`.